Request and response classes for Claude all resolved on the first try in a dog-grooming salon's reminder app. The object that actually makes the call did not. The Java developer has scrolled through everything under `com.anthropic.models` twice without finding it.

It isn't there, because the Claude API Java SDK keeps its client types apart from the request and response types. `AnthropicClient` and `AnthropicOkHttpClient` are imported under the prefixes `com.anthropic.client` and `com.anthropic.client.okhttp`.

```java
import com.anthropic.client.*;
import com.anthropic.client.okhttp.*;
import com.anthropic.models.messages.MessageCreateParams;
import com.anthropic.models.messages.Message;
```

The first two lines bring in the client types, and the last two bring in the non-beta request and response types that go with `client.messages()`. A class that sends a message to Claude draws on both branches, `com.anthropic.client` and `com.anthropic.models`.